Users of a mystery-novel outlining tool spend one in-app credit per delivered outline. The backend deducts the credit whenever it sees that a backup model ran, and a few writers complain that they paid for nothing.

The tool uses server-side fallback, the Claude API beta (header `server-side-fallback-2026-07-01`) that passes a refused request to another model. A `fallback_message` entry in `usage.iterations` proves only that a fallback model ran. When all the models decline, the iterations have the same shape as after a successful fallback: a `message` entry for each declining model, then `fallback_message`. The `content` array holds one `fallback` block for each handover, and `stop_reason` is `refusal`.

The deduction therefore has to look at `stop_reason`. In Python, with the response parsed as JSON:

```python
if resp["stop_reason"] == "refusal":
    show_declined_notice()
else:
    deduct_credit()
```